New instructions can enter a Claude Code session without disturbing the prompt cache, provided they are appended to the conversation and the cached beginning of the request (the prefix) is untouched. Skill loading and plan mode both deliver their instructions this way. One exception concerns models and not instructions: when a skill's `model` value applies and differs from the session's current model, that turn counts as a model switch and gets no cache hits.